**List Credentials on Claude Platform on AWS**

List Credentials, the beta endpoint that lists a vault's credentials, is reached on Claude Platform on AWS at the host `aws-external-anthropic.$AWS_REGION.api.aws`. The curl example signs the request with AWS SigV4 through `--aws-sigv4` and `--user`. It also sends the session token in `x-amz-security-token`, the workspace in `anthropic-workspace-id`, and the version and beta headers.

```bash
curl https://aws-external-anthropic.$AWS_REGION.api.aws/v1/vaults/$VAULT_ID/credentials \
    -H 'anthropic-version: 2026-10-21' \
    -H 'anthropic-beta: managed-agents-2026-04-01' \
    --aws-sigv4 "aws:amz:$AWS_REGION:aws-external-anthropic" \
    --user "$AWS_ACCESS_KEY_ID:$AWS_SECRET_ACCESS_KEY" \
    -H "x-amz-security-token: $AWS_SESSION_TOKEN" \
    -H "anthropic-workspace-id: $ANTHROPIC_AWS_WORKSPACE_ID"
```